Google Cloud IAM, Google Cloud's identity and access management system, controls who can call Claude Models on Google Cloud (Anthropic managed). Each API route is tied to one permission from the `claude.googleapis.com` service. `POST /v1/skills`, for instance, needs `skills.create`, and `GET /v1/models` needs `models.list`. When the caller does not hold the permission that a route needs, Google Cloud responds with an HTTP 403 error.